**Resuming a crashed job from a saved cursor**

*My usage export from the Claude Enterprise Analytics API died halfway. I had saved the pagination cursor, so I restarted this morning with that cursor and an end date moved forward one day. Got a 400. Isn't a cursor just a bookmark?*

It marks a position inside one specific query. On the cost and usage endpoints, a cursor is bound to the query that issued it, and moving the end date made yours a different query. Passing an old cursor returns a 400 error after a change to the date range, `products[]`, `group_by[]`, `order_by`, or any filter.

For the new date range, drop the cursor and begin at the first page. Then leave every parameter unchanged until that sequence of pages is finished.